To configure Fastly services through a coding agent, a user can ask "Configure a new Fastly service with caching and WAF rules" or "Help me set up logging endpoints and purge strategies for this Fastly service". For VCL work, the suggested prompts are "Lint my VCL files and fix any errors" and "Transpile my XVCL files to VCL and test them with Falco". Local Compute development has "Set up a local Viceroy dev server for this Compute app". Fastly offers these five examples in the Claude plugin marketplace listing for the Fastly Agent Toolkit.